Ingrid wants her inventory dashboard to show who last edited each bot identity and when, directly after a script makes the change.

The Claude API's Update Service Account endpoint, `POST /v1/organizations/service_accounts/{service_account_id}`, returns a `BetaServiceAccount` object, which represents a named non-human identity in the organization. An example 200 response:

```json
{
  "id": "svac_01SDCCSbTxrXDpWc1phhtcfK",
  "archived_at": "2019-12-27T18:11:19.117Z",
  "archived_by_actor_id": "archived_by_actor_id",
  "created_at": "2024-10-30T23:58:27.427722Z",
  "created_by_actor_id": "created_by_actor_id",
  "description": "description",
  "name": "ci-deploy-bot",
  "organization_role": "admin",
  "type": "service_account",
  "updated_at": "2024-10-30T23:58:27.427722Z",
  "updated_by_actor_id": "updated_by_actor_id"
}
```

Ingrid reads `updated_at` and `updated_by_actor_id` for her two columns, and shows `name`, `description` and `organization_role` beside them. The object's `type` in this example is `"service_account"`. The request itself needs an OAuth access token with the `org:admin` scope.